Getting the next batch of members from the Claude Compliance API's List organization users endpoint means handing back a token from the last response. The client copies the `next_page` value, which looks like `cGFnZV90b2tlbl9leGFtcGxlXzE3MzQ1Njc4OTA=`, and sends it in the next request without trying to decode it. Code that reads meaning into the token is relying on a format that can change unannounced. The optional query parameter that carries this token is `page`.